A freelance backend developer named Tomás is wiring up shared browsing for a travel agency's support team. His token library asks which signing algorithm to use, and he wants to pick the one that Zoom expects.

The answer is HS256. The Cobrowse SDK authorization reference in the partner-built Zoom plugin, found in Anthropic's knowledge-work-plugins GitHub repository, gives the header of a Zoom Cobrowse JWT (JSON Web Token) as follows:

```json
{
  "alg": "HS256",
  "typ": "JWT"
}
```

The `alg` field names the signing algorithm, and `typ` marks the token as a JWT. The plugin's JavaScript examples request the same algorithm when they sign a token with the SDK Secret:

```javascript
const token = jwt.sign(customerPayload, SDK_SECRET, { algorithm: 'HS256' });
```

Here `customerPayload` is the object holding the customer's claims. The agent example in the reference also signs with HS256, so Tomás uses one algorithm for both roles.